**Vetting in-house certificates ahead of an update**

Tomás manages endpoints at a manufacturer that runs its own certificate authority. He wants to know in advance whether the next rollout of Claude Desktop on 3P (third-party inference) will break sessions.

Starting with Claude Desktop 19.28495.1, the agent (the Claude Code engine behind sessions) can refuse private certificates that aren't fit for server authentication. Before devices update, Tomás checks every private root and intermediate certificate in the chain, one at a time. He saves a single certificate by itself in PEM format as `corp-ca.pem` and runs this in a terminal:

```bash
openssl x509 -in corp-ca.pem -noout -text
```

The certificate keeps working when the output shows `CA:TRUE` and any extended key usage includes `TLS Web Server Authentication`. He then repeats the command for the next certificate. Any other output means updating one device first to see whether sessions fail.